After a training session, engineering lead Hiro has watched three switches transform a briefing agent, but he can't yet tell his team which code those switches control or what to reuse in their own service.

The answer sits in the `build_options()` function of `agent.py`, in the guided demo of Anthropic's Agent SDK workshop. This Python function builds the Claude Agent SDK options, and every toggle in `config.py` (`ENABLE_TOOLS`, `ENABLE_SUBAGENTS`, `ENABLE_MEMORY`) maps to one block in it. With all toggles `False`, it returns:

```python
ClaudeAgentOptions(
    model="claude-sonnet-4-6",
    system_prompt=BASE_SYSTEM_PROMPT,
    mcp_servers={},
    allowed_tools=[],
    agents=None,
    hooks=None,
    permission_mode="bypassPermissions",
)
```

Hiro reads the function top to bottom and matches each toggle with its block. The sub-agent toggle, for example, populates `agents` with `AgentDefinition` entries. The workshop presents these options as the whole API surface needed for production agents.